A wedding caterer drafted menus and client messages with Claude at his desk, but most of his day was spent at venues. In spring 2024 his habit was to jot questions in his iPhone's notes and carry them back to the computer each evening.

The Claude iOS app fit his routine. Anthropic's notice about the Consumer Terms of Service changes effective May 1, 2024 announced that Claude was available as an iOS app, and that the way to get it was the Apple App Store. Anthropic described the app as putting AI in the user's pocket. For the caterer, that meant getting Claude from the Apple App Store on his iPhone and asking his questions on site. The same terms update clarified payment and management for subscriptions such as Claude Pro when purchased via an app, which applied if he subscribed that way.